# How to reach a dev server or a local device from a Claude Desktop SSH session

An SSH session in Claude Desktop runs Claude Code on a remote machine. This how-to covers two network tasks that need extra setup there.

## Open a remote dev server in your browser

Desktop's connection to the remote machine has port forwarding turned off, so you create the forward yourself.

1. Open a terminal on your own computer.
2. Forward the server's port. For port 3000 on a machine that you reach with `ssh devbox`, run:

```bash
ssh -N -L 3000:localhost:3000 devbox
```

3. Add `-p` and the SSH port, or `-i` and the key, if you need either one to connect to that machine.
4. Expect no output after the connection is made. Keep the command running.
5. Browse to `http://localhost:3000`.

The message `open failed: administratively prohibited` calls for a change on the remote machine. Ask its administrator to enable `AllowTcpForwarding` in `sshd_config`.

## Connect to another device on a remote Mac's network

When the remote machine runs macOS, the operating system can cut your session off from the Mac's local network. You notice this when a command aimed at another device on that network ends in `No route to host`, although the same command succeeds when you log in with `ssh` from a terminal.

1. Confirm that the Mac runs macOS 15.5 or later, which the setting requires.
2. Ask an administrator of that Mac to add the network to the Mac's allowed local networks.
3. Restart the Mac.

The change isn't limited to your session. Afterward, every program on that Mac can reach the network.